**Q: Connected my remote MCP server. How do I pull its prompts and resources into a chat?**

Use the attachment menu in Claude's message input area, where a remote MCP (Model Context Protocol) server's items appear after a successful connection:

1. Click the "Add files, connectors, and more /" indicator in the bottom-left corner of the message input area.
2. Hover over "Connectors".
3. Move the cursor over your server's "Add to" entry, for example "Add to Example Remote Server". Hovering displays the attachment menu.
4. Select the items you want to include.

The menu lists all available resources and prompts from that server, and the resources give Claude context and information from your external tools.